**The life of a message stream in the Claude API Go SDK**

A streaming request to the Claude API delivers its response as a series of events. In the Go SDK, such a request passes through four stages: opening, reading, checking for errors and closing.

Opening happens with `client.Messages.NewStreaming`, which takes a context and an `anthropic.MessageNewParams` value and returns a stream object. The params name the model in `Model`, the token limit in `MaxTokens` and the conversation in `Messages`. Closing is arranged at once, with `defer stream.Close()` on the line after the call.

```go
stream := client.Messages.NewStreaming(context.Background(), anthropic.MessageNewParams{
    Model:     "claude-opus-5-6",
    MaxTokens: 64000,
    Messages: []anthropic.MessageParam{
        anthropic.NewUserMessage(anthropic.NewTextBlock("Write a haiku")),
    },
})
defer stream.Close()

for stream.Next() {
    event := stream.Current()
    switch eventVariant := event.AsAny().(type) {
    case anthropic.ContentBlockDeltaEvent:
        switch deltaVariant := eventVariant.Delta.AsAny().(type) {
        case anthropic.TextDelta:
            fmt.Print(deltaVariant.Text)
        }
    }
}
if err := stream.Err(); err != nil {
    log.Fatal(err)
}
```

Reading is a loop. The condition `stream.Next()` drives it, and `stream.Current()` hands over one event per pass. Reaching the text inside an event takes two type switches, one nested in the other. The outer switch inspects `event.AsAny()` and selects `anthropic.ContentBlockDeltaEvent`. A delta is an incremental piece of content, and the inner switch inspects `eventVariant.Delta.AsAny()` to select the deltas of type `anthropic.TextDelta`. Their `Text` field holds the piece to print. Events and deltas of any other type match no case in this program and are skipped.

Error checking comes last. Once the loop has ended, the program calls `stream.Err()` and handles a non-nil result, here by passing it to `log.Fatal`.